**The `ClaudeBedrockAccess` trust policy**

`ClaudeBedrockAccess` is the IAM role created in the Bedrock setup for the Claude Office add-in. Its trust policy allows `sts:AssumeRoleWithWebIdentity` for the Entra OIDC provider, with a `StringEquals` condition on `<issuer>:aud`, the token's audience. That condition is the security boundary: only tokens Azure minted for the Claude add-in can assume the role. In the shell command below, `PROVIDER_ARN` is the provider's ARN, `ISSUER` its issuer, and `CLAUDE_APP_ID` the app's client ID.

```bash
aws iam create-role --role-name ClaudeBedrockAccess \
  --assume-role-policy-document '{
    "Version": "2012-10-17",
    "Statement": [{
      "Effect": "Allow",
      "Principal": {"Federated": "'"${PROVIDER_ARN}"'"},
      "Action": "sts:AssumeRoleWithWebIdentity",
      "Condition": {
        "StringEquals": {"'"${ISSUER}"':aud": "'"${CLAUDE_APP_ID}"'"}
      }
    }]
  }'
```